**I assumed a stalled Claude stream in Ruby would hang for the usual 10 minutes, but mine failed after about five minutes of silence. Is that a bug?**

That's the intended default. The 10-minute figure in the Anthropic Ruby SDK applies to non-streaming requests. A stream that has already started follows a separate rule: it fails after 5 minutes with no data.

The setting that controls this is `stream_idle_timeout`. It accepts a number of seconds, or `nil` to remove the limit, and you can set it on the client or in `request_options`:

```ruby
# Client-wide: fail after 60 seconds without data
anthropic = Anthropic::Client.new(stream_idle_timeout: 60)

# One request: no idle limit
stream = anthropic.messages.stream(
  max_tokens: 1024,
  messages: [{role: "user", content: "Hello, Claude"}],
  model: Anthropic::Model::CLAUDE_OPUS_5_6,
  request_options: {stream_idle_timeout: nil}
)
```